Candidates rehearse with a mock-interview app whose quick questions need tiny replies and whose closing feedback is long and streamed. The conversation now lives on the server between turns, and the developer is unsure which settings are safe to adjust along the way.

On a Claude API message thread (beta, header `message-threads-2026-08-12`), each request field belongs to one of three groups:

- **Create-only:** sent just on the request that opens the thread. These are `system` and `tools`.
- **Fixed:** sent on every request with the opening values, for example `model`, `thinking` and `output_config`.
- **Free:** allowed to differ per turn. These are `max_tokens`, `stop_sequences`, `stream`, `metadata`, `service_tier`, and other fields that Anthropic's message threads documentation doesn't name.

The app can therefore raise `max_tokens` and switch on `stream` for the feedback turn within the same thread. Changing a create-only or fixed field takes a new thread.